An IT technician at a school district stores an access token so that Claude can call the bus scheduling service from Slack. The request succeeds, but he suspects he pasted the token with a character missing and wants to read it back.

The Claude Tag beta organization API will not show it. The token is the secret of a credential held by a Bundle, a set of grants attached to Slack channels or workspaces. When a credential is added, its secret is not tried against the service, so success does not prove the token works. No response ever returns the secret either.

```
GET /v1/organizations/claude_tag/bundles/{bundle_id}/credentials
GET /v1/organizations/claude_tag/bundles/{bundle_id}/credentials/{credential_id}
```

List Bundle Credentials returns the Bundle's credentials newest first by `created_at`, and Get Bundle Credential returns one. Both confirm that his credential exists, and both leave the secret out.